**We're on a Claude Team plan with OneLogin. I assumed SCIM comes with SSO, so I'm planning to fill in the Provisioning tab next. Anything to watch for?**

SCIM doesn't come with single sign-on (SSO) on a Team plan, so leave that step out. SCIM provisioning, in which OneLogin creates, updates, and deletes users in Claude, is limited to Enterprise plans and eligible Console organizations. Your Team plan still supports SSO through OneLogin, and you can use JIT (just-in-time) provisioning instead of SCIM. The Claude Help Center article "Set up JIT or SCIM provisioning" explains that option. After mapping the email attribute, go straight to assigning people in the Users tab of the Claude app in OneLogin.